**Q: We rewrote one sentence in our top-level system prompt, and the long chat history stopped getting cache hits too. We never touched the messages. Bug?**

A: That's expected behavior in Claude prompt caching on the Messages API. The cached prefix is built in layers, in the order `tools` → `system` → `messages`, and a change at one level invalidates that level and every level after it. Your edit landed in `system`, so the system cache and the messages cache were both invalidated, while the cached tool definitions stayed valid. An edit one level higher costs more: modifying a tool definition's name, description or parameters invalidates the entire cache, because `tools` comes first and the other two levels build on it.